Following an afternoon of restarts, a freelance web developer fires a test request at her local alert listener and `curl` fails with "connection refused". The listener belongs to a Claude Code webhook channel, an MCP server that Claude Code spawns as a subprocess and that forwards HTTP POSTs into the session. Channels are in research preview.

Two causes explain this error: the port isn't bound yet, or a stale process left from an earlier run is holding it. The command `lsof -i :<port>` shows what is listening, which for her port 8788 is:

```bash
lsof -i :8788
```

If the output shows a stale process, she stops it with `kill` before restarting her session. She then relaunches with `claude --dangerously-load-development-channels server:webhook`, and Claude Code starts the listener again without her running the server by hand.